The Claude marketplace page for Informatica Catalog Discovery, an MCP server plugin for Cloud Data Governance and Catalog (CDGC), carries a warning about trust. It tells users: "Only use plugins from developers you trust." The page explains that Anthropic does not control which tools developers make available, and that Anthropic cannot verify that those tools will work as intended or that they won't change.